**Q: Does Draup for Sales give company financials, or just a blurb?**

It gives both. Draup's listing for Draup for Sales, a plugin in the Claude marketplace, describes a category called account profile and financials. The profile side covers what a company does and where it operates. The financial side covers the company's revenue, its IT spend and its R&D (research and development) spend, along with revenue broken down by business unit and by region. A seller can ask about an account and get these figures from Draup's proprietary data, with access following that user's Draup subscription and permissions.